**Unproven because too new, or unproven although covered?**

An event in your file can lack a proof for two distinct reasons. Its index may be beyond every checkpoint published during the wait, in which case the check is merely incomplete and ends with status `3`. Alternatively, the index was inside the latest checkpoint from the start, yet the inclusion proof never arrived before time ran out. That is a verification failure, status `1`. `axt-verify events FILE` draws this distinction for the beta Access Transparency transparency log.